**I was scrolling through the Code w/ Claude 2026 talks and spotted one from Mercari with "human-on-the-loop" in the name. It sounded interesting, but who gave it, and what did it actually cover?**

Yu Nakai was the speaker. The full title of the Code w/ Claude 2026 session is "Toward human-on-the-loop: How Mercari is transforming our software development into AI-native." In it, Nakai shares how Mercari built two things: Agent-Spec Driven Development, abbreviated ASDD, and an Agent Harness. Their purpose was to shift Mercari from Human-in-the-Loop to Human-on-the-Loop, the change that gives the talk its title. The session description sets this work against a specific problem at Mercari, which was that expertise had become trapped in individual chat logs.